**Building the address claude.ai uses for a tunneled server**

Start with the name of the server's route, say `docs`. Follow it with the domain copied from the tunnel's page, such as `abc123.tunnel.anthropic.com`, and finish with the path the MCP server uses, such as `/mcp`. The result is:

```text
https://docs.abc123.tunnel.anthropic.com/mcp
```

This is the connector URL for a Claude Enterprise MCP tunnel. Three MCP servers would need three custom connectors, because each server gets one of its own.